**Tags and acknowledgment on an MCP subscription stream**

On an open subscription stream in the Model Context Protocol (MCP), revision 2026-07-28, the `notifications/*` messages coming from the server carry a tag, the `subscriptionId`. They are not the first thing the client receives. Once the client has sent `subscriptions/listen` to ask for change notifications, the server begins by confirming the subscription, and that confirming message is `notifications/subscriptions/acknowledged`.